**Actor `type` and `group.actor_type` in Get Cost By Dimension**

The `type` of an actor, the identity to which usage is attributed, takes one of four values in the Claude API's beta endpoint `GET /v1/organizations/analytics/cost`:

- `user_actor`, with a tagged `user_id`
- `service_account_actor`, with `service_account_id`
- `federated_actor`, with `provider` and `subject`
- `api_actor`, with `api_key_id`

`group.actor_type` uses the same four values and matches `actor.type` when `actor` is set. It is populated only when `actor_type` is in `group_by[]`.